**Whether to hide the upload tool from some tool lists**

Dmitri runs a logistics connector with a tool that receives shipping documents from Claude. To be tidy, he drops that tool from `tools/list` whenever the request doesn't mention file support.

With the experimental MCP extension `io.modelcontextprotocol/files`, that filter should go. The server should include the file-receiving tool in every `tools/list` response to an account that it shows the tool to, even if the request doesn't declare the extension. The check belongs on each `tools/call`, whose `params._meta` on MCP revision 2026-07-28 can declare `upload`:

```json
{
  "io.modelcontextprotocol/clientCapabilities": {
    "extensions": {
      "io.modelcontextprotocol/files": { "upload": {}, "download": {} }
    }
  }
}
```

A request of an older revision declares neither capability. If Dmitri's server advertises `upload`, a call doesn't declare it, and the file argument has a `size` above 0 and no `data`, he returns error `-32021` and doesn't run the tool. Claude sends files only to connectors added from the Connectors Directory.